Creating a new workspace for a project on Claude Platform does not bring the whole engineering team into it. Certain members need to be added to that workspace explicitly, and again to any further workspace they should use. There is no equivalent step for the default workspace, where no member list exists and the organization role decides access. The members who need explicit adding are those holding the organization user or organization developer role.